Claude Haiku 5.5 succeeded Claude Haiku 4.5 and now holds the position of current Haiku on the Claude API. Speed and low cost define its role. It suits work that arrives in high volume and is sensitive to latency, with classification, routing, extraction and sub-agent tasks as typical cases. When someone asks for "Haiku" without naming a version, Claude Haiku 5.5 is the default choice.